A user can complete single sign-on in Claude Desktop on third-party (3P) and still have requests refused by the LLM gateway. On LiteLLM, confirm that the person has a LiteLLM user record, because users without one are rejected. On any gateway, look at the token that arrives and compare it with the gateway's validation settings, namely the audience, the issuer and the keys.